Whether an unsupported constraint such as `minLength` reaches the Claude API depends on how the structured outputs schema was written. A raw schema in `output_config` travels exactly as supplied. With a Pydantic model or a Zod schema, the constraint is stripped before sending and then checked on the client, work that the Claude Python and TypeScript SDKs do automatically.